Re-establishing context after stepping away from a task takes ramp-up time, and one engineering team found that plan mode in Claude Code reduced it, making features easier to ship and bugs easier to fix. The same team handles different tickets in parallel, using multiple context windows, and applies custom checks and tooling when reviewing what Claude produces. Anthropic's case study describes this workflow at Gambit Robotics, where most engineering involves complex, stateful logic.